Code review at a solar-installation quote builder catches a one-letter difference. A developer copied a field name from the Java billing service into a PHP admin panel that ties an installer's storage bucket to that installer, and the capitalization doesn't match the PHP SDK.

The field is the `user_profile_id` parameter of `POST /v1/organizations/external_storage`, the Admin API call that registers a customer-held Enterprise Frontier Safeguards (EFS) bucket on Claude Platform. Its spelling varies:

| SDK | Name |
|---|---|
| Python | `user_profile_id` |
| Java | `userProfileId` |
| PHP | `userProfileID` |
| C#, Go | `UserProfileID` |

The PHP panel needs `userProfileID`. The value is the installer's user profile ID, and it has to be set at registration. It can't be added later, and without it other customers' data can end up in the bucket.